Automatic discovery of newer models applies to only two of the five inference providers on self-hosted Claude Managed Agents. Servers that call Claude Models on Google Cloud (`vertex`), Microsoft Foundry (`foundry`) or a model gateway that you run (`gateway`) must have a model that postdates their release added to their settings. Where the server can look the model up in the provider's model list, there is usually nothing to change, and that holds when `inference.provider` is `anthropic` or `bedrock`.